A developer experience manager has to take a new coding tool from a few volunteers to an entire department, and she has no budget for training days. She is looking for a rollout pattern that someone has already run.

Doctolib's adoption of Claude Code, described in Anthropic's case study, followed a simple sequence. The healthcare company ran a pilot with 30 engineers and then rolled Claude Code out to its whole development team. Engineers onboard themselves in under five minutes, starting from VS Code, JetBrains or the command line. Doctolib's platform team also maintains a shared repository of prompts, custom commands and subagents, and every engineer pulls that repository at setup. In this pattern, a central team looks after the common material while individual engineers handle their own start.